To set up several breakout rooms in one step, a Zoom Windows Meeting SDK app opens a transaction with `CreateBOTransactionBegin()`, calls `AddNewBoToList` once for each room name, and finishes with `CreateBoTransactionCommit()`, which creates every room together. These three methods, as documented by the Zoom plugin in the knowledge-work-plugins repository from Anthropic, belong to a helper four levels down the singleton tree, `IBatchCreateBOHelper`.

```cpp
IMeetingBOController* boCtrl = meetingService->GetMeetingBOController();
IBOCreator* creator = boCtrl->GetBOCreatorHelper();
IBatchCreateBOHelper* batch = creator->GetBatchCreateBOHelper();

batch->CreateBOTransactionBegin();
batch->AddNewBoToList(L"Room 1");
batch->AddNewBoToList(L"Room 2");
batch->CreateBoTransactionCommit();
```